Forced tool use lets developers instruct Claude on tool selection. Anthropic included it in the May 30, 2024 release of tool use, the feature through which Claude 3 models interact with external tools and APIs. A developer can specify which tools Claude should use or leave the choice with Claude, and Anthropic said this helps create more targeted and efficient applications.